**Q: Round 4 moved the test score by half a point. Highlight it or not? (`/claude-api hillclimb` final report)**

Highlight it only if that delta clears noise. The final report of a hill-climb, the run-read-change-rerun loop against a Claude app's eval, includes a per-round table of train scores, test scores and guardrail columns. In that table you flag just the deltas that are larger than noise. Any delta that falls within noise gets greyed out or suppressed.

The reason is where the reader looks. If a wiggle that could be chance has the same emphasis as a real move, the real move is harder to find. So check the half point against noise first, and if it doesn't clear, grey it out so that attention lands on what moved.